While a tool call is being resolved on the Claude API, the reasoning that led to it still takes up context window space, because that thinking block travels in the input with the tool result until the user speaks again. This holds even on models such as Claude Haiku 4.5, where the API otherwise removes earlier thinking automatically. Those are the models that strip previous thinking blocks.